**Turns that appear with no new prompt**

Chiara's build-monitoring console displays every user-role message as if the operator had typed it, so operators see entries they never wrote after background jobs finish.

In the TypeScript Agent SDK, those messages have an `origin` (type `SDKMessageOrigin`) with `kind: "task-notification"`. It marks a synthetic turn injected for a delivery that arrives without a fresh user prompt, such as a finished background task. A prompt the application declares as a scheduled run carries it too.

The optional `subkind`, which requires Claude Code v2.1.213 or later, marks what raised the notification: `scheduled-trigger`, `peer-send-message` (v2.1.224 or later) or `external-event` (v2.1.330 or later). Background events such as a finished task have no `subkind`. The origin can also carry `fireReason` and `runId`. Chiara styles these turns as system notices and prints the `subkind` when one is present.